**Pointing an MCP server at a file bundled in the plugin**

When a Claude Code plugin's MCP server runs a script shipped inside the plugin, the configuration can refer to that script through a variable that Claude Code replaces with the real path. Substitution happens in `command`, in `args`, and in `env`. Since every `args` element reaches the process as a single argument, you can leave it unquoted:

```json
"args": ["${CLAUDE_PLUGIN_ROOT}/server.js"]
```

The variable shown is `${CLAUDE_PLUGIN_ROOT}`, and the plugin's other path variables are expanded in those same three fields.